**Gaps in refusal fallback middleware coverage: Rust, `ant`, and two PHP clients**

The client-side refusal fallback middleware, a beta Claude SDK feature that retries `stop_reason: "refusal"` responses on fallback models, is missing from the Rust SDK and from the `ant` CLI. PHP has it as `RefusalFallbackMiddleware`, but it only acts on beta-namespace calls. Because the PHP clients for Amazon Bedrock (`bedrock-mantle`) and Microsoft Foundry lack a beta namespace, developers using those clients write the retry themselves.